The pitch-deck skill's PowerPoint XML Reference, in the anthropics/financial-services repository, warns that direct XML editing can corrupt PowerPoint files if it is not done carefully. It gives three reasons: PowerPoint XML has interdependencies such as relationship files and content types, invalid XML or missing relationships can corrupt the entire file, and shape IDs must be unique across each slide. Its instruction is to always work on a backup copy and never edit the original file directly.